An install that reports success on a Mac can still leave Claude Desktop exactly as it was. macOS gives that report even when it has kept a newer app in place. In a third-party (3P) deployment, this happens when the deployed Claude Desktop `.pkg` carries an older version than the app already installed, so the version comparison belongs before the deployment and the success message can't stand in for it.